A sync job that copies Claude Enterprise groups into another system could wipe a group's recorded roles if it confuses a failed lookup with an empty result. The Admin API keeps those cases apart in `role_ids`, the list of attached custom role IDs. An empty array, `[]`, says no roles are attached. When role data could not be fetched for the moment, the value is `null`, and the job should read the group again.